**`Shell command failed for pattern "..."` in skills**

Claude Code shows `Shell command failed for pattern "..."` for any skill that injects dynamic context, meaning a skill containing a shell command in the `` !`<command>` `` form. When such an injected command fails, that invocation of the skill is aborted. A sibling message, `Shell command permission check failed for pattern "..."`, fires before the command runs at all and means the command's permission check didn't allow it.